**`name@synced` plugins in Claude Code cloud sessions**

The `@synced` suffix marks a plugin that was synced from claude.ai into a Claude Code cloud session. Claude Code 2.1.239 (August 21, 2026) introduced the `name@synced` display form and made these plugins work with the enable and disable commands:

```
claude plugin enable <name>@synced
claude plugin disable <name>@synced
```

The release also set a precedence rule: a synced plugin never overrides a plugin with the same name that you installed yourself.